Marcus, a freelancer, is cleaning up a client's Node server that connects to Jira. Someone named it after a single feature and appended a year, and he wants a name that will still fit as the server grows.

Anthropic's mcp-builder guide for Node/TypeScript MCP servers on v1 of the SDK requires the format `{service}-mcp-server`, in lowercase with hyphens. Its examples are `github-mcp-server`, `jira-mcp-server` and `stripe-mcp-server`. The guide sets four criteria for the name: it should be general rather than tied to specific features, descriptive of the service or API being integrated, easy to infer from the task description, and free of version numbers or dates. The feature name and the year both break these rules, so Marcus renames the project `jira-mcp-server`. The version number goes in the separate `version` field of `McpServer`:

```typescript
const server = new McpServer({
  name: "jira-mcp-server",
  version: "1.0.0"
});
```